**Q: I heard the ELA teacher plan in the `k12-lesson-differentiation` skill is capped at three pages. True? And what gets trimmed if it runs long?**

True. In Anthropic's `k12-lesson-differentiation` skill, the English language arts teacher plan document (`id: teacher_plan`) has a maximum of 3 pages. Its length budget is about 1,200 words rendered, which the skill describes as "the 3-page cap in practice." If the plan needs cutting, Claude is told to tighten the tier sections and the overview first, before touching the closers. The closers are the three closing sections named Flexible Grouping, Why this works and Next Steps.